**Telemetry resource attributes** is a Claude for Government setting that adds labels to every telemetry record each product sends, such as an agency name or an environment name. The labels let the agency's collector tell where each record comes from. Nothing is set by default, and the setting applies to all products. A list set at an organization or group replaces the inherited list, so any attributes that should still apply have to be repeated there.